**How to work with GitHub from Claude Code using the GitHub plugin**

The GitHub plugin in the Claude plugin marketplace gives Claude Code a direct connection to GitHub by way of the official GitHub MCP server, which opens GitHub's full API to Claude Code. Using it takes two steps once the plugin is installed.

**Step 1: Connect your GitHub account.** This comes before any work with repositories.

**Step 2: Ask in natural language.** With the account connected, you describe what you want in ordinary sentences. You do not write API calls yourself, because the plugin takes care of authentication and API calls automatically.

The plugin's marketplace listing suggests prompts to try, among them:

- "Create an issue for the login bug in my-app repo"
- "Review the latest PR on my project" (PR is short for pull request)
- "Show me failed GitHub Actions runs"
- "Search for repositories about machine learning"
- "List open issues assigned to me"

**What else to ask for.** These prompts sample a wider set of key capabilities. The plugin can create issues and pull requests, and it can update existing ones. It supports code review with AI assistance. For automation, it monitors GitHub Actions workflows and analyzes build failures, so the prompt about failed runs can be followed by a request to look into one of the failures. Managing releases is also among the listed capabilities.